The `AnthropicSelfHostedEnvironmentAccess` managed policy belongs to Claude Platform on AWS, which provides the Claude API with AWS billing and IAM authentication. It was introduced on May 29, 2026, together with new IAM actions. The occasion was the arrival of three Claude Managed Agents features on that platform on the same day: webhooks, multiagent orchestration, and self-hosted sandboxes, the last being an alternative to running tool execution in Anthropic's infrastructure.